Client code for Claude Managed Agents should be ready for a web tool setting to fail after the agent was created successfully. Acceptance at create time is not final, since each session re-checks the configuration the first time it initializes `web_search` or `web_fetch`. A setting that has stopped being valid sends the session to `idle`, and no automatic retry follows. The event that signals this failure is `session.error`.